**Q: What sort of job actually counts as "big enough" for a workflow run? I need concrete cases to put in my agent's prompt.**

Typical cases for a dynamic workflow run in Claude Managed Agents (beta) are scanning a whole repository, checking many sources, and reviewing more than a few contracts. Pick the equivalents in your agent's own domain and name them in its system prompt.

State the other side too: the small tasks the agent should do alone. A contract-review agent draws the line this way:

```text
You review contracts. When you're asked to review more than a few contracts, start a workflow run that reads them in parallel and combines the findings. Review one or two contracts yourself, without a run.
```

The last sentence matters for cost, as every agent in a run consumes tokens.